**The bioRxiv connector in Claude**

The bioRxiv connector links Claude to two preprint servers, bioRxiv and medRxiv. A preprint is an unpublished manuscript that scientists share before journal peer review. With the connector set up, researchers can ask Claude to search for preprints, retrieve them and summarize them, which lets them follow emerging research months before it appears in a peer-reviewed publication. The integration relies on Claude's ability to use remote connectors.